**Q: Looking up a Grid-wide Slack channel in the Claude Tag API returned an empty list rather than an error. Is the channel really missing?**

Maybe not. An empty list means that the channel isn't set up (has no Claude Tag settings record) under the IDs that you sent. A channel shared with a whole Enterprise Grid might be stored under the Grid's ID instead.

With all Slack ID parameters supplied (`slack_workspace_id` and `slack_channel_id` for List Slack Channels, `slack_workspace_id` for List Slack Workspaces), this beta API for Claude Enterprise organizations gives one of three results:

- One item: the channel or workspace is set up.
- An empty list: nothing is set up under those IDs.
- A `404`: the workspace isn't yours, or it's a Grid workspace that isn't set up.